Midway through moving a bike-shop's repair-quote tool from PHP to Ruby, a contractor translates its Claude Opus 4.6 call line by line and trips over the names. Both versions use Amazon Bedrock's `bedrock-runtime` endpoint.

The Anthropic PHP SDK's `Bedrock\Client::withCredentials` takes four named arguments, where `securityToken` is the AWS session token:

```php
<?php

use Anthropic\Bedrock;

$client = Bedrock\Client::withCredentials(
    accessKeyId: getenv('AWS_ACCESS_KEY_ID'),
    secretAccessKey: getenv('AWS_SECRET_ACCESS_KEY'),
    region: 'us-west-2',
    securityToken: getenv('AWS_SESSION_TOKEN'),
);

$message = $client->messages->create(
    maxTokens: 256,
    messages: [['role' => 'user', 'content' => 'Describe a brake service.']],
    model: 'global.anthropic.claude-opus-4-6-v1',
);
echo $message->content[0]->text;
```

Ruby's client can be created with no arguments. The limit becomes `max_tokens`, and the text is read from `message.content.first.text`:

```ruby
require "anthropic"

client = Anthropic::BedrockClient.new

message = client.messages.create(
  model: "global.anthropic.claude-opus-4-6-v1",
  max_tokens: 256,
  messages: [{role: "user", content: "Describe a brake service."}]
)
puts message.content.first.text
```

Because models numbered 4.6 or lower don't support API version `2026-10-21` on Bedrock, each SDK stays pinned to the last major version before it.